Food truck owners use a Ruby script to pick tomorrow's location. Its author wants to pause after Claude's first weather lookup, print what came back, ask about a second city, and only then let things finish.

The Claude Ruby SDK's tool runner, which is in beta, supports stepping through its tool-calling loop. `next_message` advances one turn, and by the time it returns, that turn's assistant message and tool result are already appended. `feed_messages` injects follow-up messages between turns and takes a splat, not an array. `runner.params.update(...)` changes request parameters in place.

```ruby
runner = client.beta.messages.tool_runner(
  model: Anthropic::Model::CLAUDE_OPUS_5_6,
  max_tokens: 1024,
  max_iterations: 10,
  tools: [GetWeather.new],
  messages: [{role: "user", content: "What's the weather in San Francisco?"}]
)

message = runner.next_message
puts message.content

runner.feed_messages({role: "user", content: "Also check Boston."})
runner.params.update(max_tokens: 2048)

runner.run_until_finished
```